**Which license covers which part of the C# SDK**

Someone checking the terms for code from the Anthropic SDK for C# should ask when that code appeared. A release that came out ahead of the move away from the MIT License remains MIT-licensed, and so does a third-party contribution merged ahead of that move. Apart from those exceptions, the project's license is the Apache License, Version 2.0.